**`data` in a base64 image source, built in three steps**

`data` is the field of a Claude API base64 image source that holds the picture as a base64 string. After `import base64`, Python code produces it in three steps. First, the file is opened with mode `"rb"`. Second, `base64.standard_b64encode(f.read())` encodes the bytes. Third, `.decode("utf-8")` converts the encoded result to text.

```python
import base64

with open("image.png", "rb") as f:
    image_data = base64.standard_b64encode(f.read()).decode("utf-8")

source = {"type": "base64", "media_type": "image/png", "data": image_data}
```